**Why are there two Google-sounding features in the Rust crate for Claude, and how do I choose?**

Claude Models on Google Cloud comes as two offerings, and the Anthropic Rust SDK (beta) has one Cargo feature for each. Choose by who manages the offering that you use. The Google managed one needs the `vertex` feature, and its module is `vertex`. The Anthropic managed one needs the `google-cloud` feature, and its module is `google_cloud`, spelled with an underscore. Both modules are imported from `anthropic::platforms`.

For the Google managed offering, run `cargo add anthropic --features vertex` and build the client like this:

```rust
use anthropic::platforms::vertex;

let client = vertex::ClientBuilder::from_env()
    .region("global")
    .project("my-project")
    .build()?;
```

For the Anthropic managed offering, run `cargo add anthropic --features google-cloud` instead.